### A `string` field tagged nullable

**Question.** I spotted `api:"nullable"` on a plain `string` in an Anthropic Go SDK response struct. A Go string can't hold null, so is that a typo for `*string`?

**Answer.** It's intentional. The tag marks a property that the API may send as `null`, but the field remains a plain value. This illustrative struct shows the layout:

```go
type Animal struct {
	Name string `json:"name" api:"nullable"`
	JSON struct {
		Name        respjson.Field
		ExtraFields map[string]respjson.Field
	} `json:"-"`
}
```

When `null` arrives, `res.Name` reads as `""`. The information that it was `null` lives in the `JSON` metadata struct, which is tagged `json:"-"` and holds one `respjson.Field` per property. There, `res.JSON.Name.Valid()` is false and `res.JSON.Name.Raw()` equals `respjson.Null`.